Sam has finished the asking-and-answering part of a Windows app for a design agency's client calls. The next ticket reads: find where incoming requests to turn on, start or use the AI question feature reach our code.

`IMeetingAICompanionQueryHelperEvent`, the event interface for AI Query in the Zoom Meeting SDK for Windows, includes request-handling callbacks alongside its state and answer callbacks. Three cover received requests to enable the feature, start it and send queries, and a fourth is the enable-action callback. Each has its own handler type. The AI Companion example in the partner-built Zoom plugin overrides all four with empty bodies:

```cpp
void onReceiveRequestToEnableQuery(
    IMeetingApproveEnableQueryHandler* pHandler) override {}
void onReceiveRequestToStartQuery(
    IMeetingApproveStartQueryHandler* pHandler) override {}
void onQueryEnableActionCallback(
    IMeetingEnableQueryActionHandler* pHandler) override {}
void onReceiveRequestToSendQuery(
    IMeetingApproveSendQueryHandler* pHandler) override {}
```

Sam's request handling goes inside those braces.